**A launcher run with `--version` and no session variables**

A corporate launcher on an SSH host sometimes gets called with an engine path and `--version` while `ANTHROPIC_BASE_URL` and the other variables that Claude Desktop on 3P sets for a Code session are all missing. The launcher must tolerate that, execute the given path with `--version`, and return Claude Code's own exit status. The caller is Claude Desktop's remote server on the host, which imposes a time limit and makes the call while placing or checking the Claude Code engine. This run is known as the version check.